# Decision guide: which Cowork feature fits your vendor paperwork

Cowork is a workspace in Claude for tasks that involve your files and browser. Match your need to one of the cases below.

**You are choosing where to work.** Cowork is in the Claude Desktop app. Web and mobile access comes through remote sessions, whose availability you should check for your plan.

**Claude needs to read documents on your computer.** Download Claude Desktop, start a Cowork session and select **Work in a folder** in the chat bar. For onboarding vendors, choose the folder with the tracker, the contract templates and the vendor details.

**Two jobs don't depend on each other.** Ask Claude to spin up subagents, which take on independent tasks at the same time. Updating the vendor tracker while a contract is being generated is one such case.

**A vendor needs one more document.** Send a follow-up prompt in the same session. Claude can produce NDAs, SOWs or other vendor documents from your templates with the vendor details it already used. Name the template and the destination: "Also generate an NDA from our template at ~/Documents/Templates/NDA-Template.docx and save it in the same folder as the MSA." Here, MSA refers to the master service agreement generated earlier in the session.

**The paperwork is scattered.** Claude can create folders, move or copy documents and save new files. To give one vendor a dedicated folder, write: "Create a folder called Meridian-Solutions in ~/Documents/Vendors and move the MSA there. Also save a copy of their contact details as a text file."